`/ai-governance-legal:customize`, a skill in Anthropic's claude-for-legal AI Governance plugin, tells Claude to flag internal inconsistency. When a requested change would leave the practice profile at odds with itself, Claude is to point out the tension and ask which setting the user wants. The skill gives two examples: an aggressive risk posture paired with escalation set to "everything goes to the GC", and "EU AI Act in scope" paired with "no systems flagged for the EU".